**We run our Claude Agent SDK agent on serverless functions, so the follow-up request usually lands on a different host. I have the session ID saved. Why can't I just pass it to `resume`?**

The ID alone isn't enough. By default, resuming depends on the session file existing on the current machine, where Claude Code keeps it under `~/.claude/projects/`. A different host doesn't have that transcript, which is the saved record of the prompts, tool calls, tool results and responses.

To resume across machines or in serverless environments, mirror the session transcripts to shared storage with a `SessionStore` adapter. Keep capturing `session_id` from the result message as well, since `resume` still needs the ID to identify which session to return to.